Troubleshooting: HTTP 400 after a model swap

"Our Go service uses the Claude API's advisor tool and ran fine. Yesterday someone edited the model names in config, and now every request fails with a 400. Nothing else changed. Where should I look?"

Compare the two models. A request with the advisor tool (beta) names an executor, which is the request's top-level model, and an advisor, set on the tool. The advisor must be >= the executor, and an invalid pair returns 400. In Go, check `Model` on `anthropic.BetaMessageNewParams` against `Model` on `anthropic.BetaAdvisorTool20260301Param`. One valid arrangement is `"claude-sonnet-5-6"` as executor with `"claude-opus-5-6"` as advisor. If the edit left the advisor ranked below the top-level model, that explains the failures.